**The Messages API as the home of structured outputs**

The Messages API (`/v1/messages`) offers structured outputs, which hold Claude's responses to a schema, on every model. Support spans the Claude API, Amazon Bedrock, Amazon Bedrock (bedrock-runtime), Claude Platform on AWS, Claude Models on Google Cloud (Anthropic managed), Claude Models on Google Cloud (Google managed), and Microsoft Foundry. Managed Agents is the exception, as structured outputs are not available there.